**Turn limits and upfront planning in a Managed Agents client**

Two jobs land in your own code once Anthropic's infrastructure runs the loop with Claude Managed Agents (beta). One is keeping a count of turns on the client side. The other is getting a plan before any work starts, done by running one session that only plans and following it with another that carries the plan out. Developers coming from the Claude Agent SDK know these as `max_turns` (`maxTurns` in TypeScript) and plan mode.